**Q: `video-capturing-change` versus `video-active-change` in the Zoom Video SDK for Web: what's the difference?**

The first concerns local video capture. `video-capturing-change` fires when the local capture state changes, and its `state` is `'Started'`, `'Stopped'` or `'Failed'`, so it is where a local capture failure shows up. `video-active-change` fires when video becomes active or inactive; its `state` has the type `VideoActiveState`, and the payload also includes a numeric `userId`. Of the two, only `video-active-change` carries a user ID. The partner-built Zoom plugin for Claude documents both in its events reference:

```typescript
client.on('video-capturing-change', (payload: {
  state: 'Started' | 'Stopped' | 'Failed';
}) => {});

client.on('video-active-change', (payload: {
  state: VideoActiveState;
  userId: number;
}) => {});
```